**`BetaManagedAgentsSessionThreadStats`**

`BetaManagedAgentsSessionThreadStats` is a Managed Agents object in the Claude API's beta sessions API. Its description reads "Timing statistics for a session thread." A session thread is a thread under a session, addressed at `/v1/sessions/{session_id}/threads/{thread_id}`. The object concerns timing; token usage for a thread is described by a separate object, `BetaManagedAgentsSessionThreadUsage`.